`-audience`, `-socketPath` and `-output json` are the flags given to `spire-agent api fetch jwt` when checking a JWT-SVID (a SPIFFE workload's signed token) for Claude API federation:

```bash
spire-agent api fetch jwt \
  -audience https://api.anthropic.com \
  -socketPath /run/spire/sockets/agent.sock \
  -output json \
 | jq -r '.[0].svids[0].svid' \
 | jq -rR 'split(".")[1] | gsub("-";"+") | gsub("_";"/") | @base64d | fromjson'
```

JSON output arrives as an array with two elements, the SVID response and the bundle response. That shape is why the first `jq` starts at `.[0]` to extract the bare token. The second `jq` decodes the payload. SPIRE versions without an `-output` flag print a labeled block instead, so this form does not apply to them.